Permissions and data security already set in Sisense carry over without change when someone queries Sisense from Claude, because each request is made under the identity of the Sisense user who signed in. Nothing stored in Sisense, whether a dashboard, widget, model or data, is created, edited or deleted along the way. These are the access and governance terms of the Sisense MCP connector.